**Agent identity in Claude Tag**

Agent identity is the way Claude Tag, which puts Claude in a team's Slack channels on Team and Enterprise plans, handles who Claude is in connected services. Claude gets its own accounts in those services, such as an issue tracker or a data warehouse. This affects both audit logs and access. For example, when Claude pulls the five most recent issues from an issue tracker connected with Claude's own account, the request shows up in that tool's audit log under Claude's account.